**Q: I built a skill on Claude.ai with skill-creator and was hoping it would tune the description so the skill triggers more reliably, but it seems that part is left out. Why?**

The reason is a missing tool. In the skill-creator skill from the anthropics/claude-plugins-official repository, description optimization is the process that tests and improves the description field in a skill's SKILL.md frontmatter for better triggering accuracy. That process requires the `claude` CLI tool, specifically `claude -p`. The skill's Claude.ai instructions therefore tell Claude to skip description optimization when it is running on Claude.ai. The main loop of drafting, testing, reviewing and improving the skill still applies there.